Sonnet is Anthropic's versatile model class for everyday tasks. Anthropic's July 24, 2026 article on choosing a Claude model says Sonnet provides a balance of performance, cost and speed for the widest set of general-purpose use cases. Those include high-volume sub-agents in multi-agent orchestration setups. The company also says Sonnet is often the best choice when a model is involved in high-frequency customer-facing workloads.